Discover Companies, the first step of the deal-sourcing skill in Anthropic's anthropics/financial-services repository, tells Claude to ask the user which sector or industry they are looking in, for example "B2B SaaS in healthcare" or "industrial services in the Southeast". The search also works from deal parameters: revenue range, EBITDA range, growth profile, geography, and ownership type. The ownership types listed are founder-owned, PE-backed (backed by private equity), and corporate carve-out.